**Fable or Mythos as the model behind a managed agent?**

*I'm new to Claude Managed Agents and every example I've run uses Opus or Sonnet. Can an agent use a Fable or Mythos model, and what are the exact IDs?*

Yes, the Managed Agents beta supports seven models across those two families.

```
claude-fable-5-2
claude-fable-5-1
claude-fable-5
claude-mythos-5-2
claude-mythos-5-1
claude-mythos-5
claude-mythos-preview
```

Both families have a `5`, a `5-1` and a `5-2` ID on the list. Mythos has one extra entry, `claude-mythos-preview`, which has no version number in its name. These seven are supported alongside the Opus, Sonnet and Haiku models that Managed Agents accepts.